Feeding notes at a dog-boarding kennel live in a spreadsheet that a developer copies into the agent's prompt before every shift. The agent runs in a Claude Managed Agents self-hosted sandbox on the kennel's own server, and it should carry those notes from session to session by itself.

A memory store fits: the worker (the process you run for the sandbox) downloads the store as files under `/mnt/memory/` and syncs the agent's changes back. List the store in `resources` when creating the session, up to 8 stores per session. The feature is in beta, so requests need the beta header `managed-agents-2026-04-01`. Beta headers unlock experimental features before they join the standard API. The worker must also be able to mount stores, which means `ant` CLI 1.33.0 or later, or `EnvironmentWorker` from the Python, TypeScript or Go SDK.